HD video that does not work in a web app built on the Zoom Meeting SDK for Web has a specific remedy in the Zoom plugin's `zoom-meeting-sdk-web` skill: turn on the SharedArrayBuffer headers. Gallery view and virtual backgrounds share the same dependency as HD video. According to the skill, all three of these meeting features require SharedArrayBuffer.